**Which account an OAuth app's back end uses to call the Claude API**

The back end of an OAuth app authenticates as the app's operator service account when it makes Claude API calls. In the Claude Compliance API feed (`GET /v1/compliance/activities`), the record of the app's creation, `platform_oauth_app_created`, can give that account's tagged ID. Expect a null or missing value for an app that uses Apple App Attest, and likewise for an app created without such an account set. The optional field to read is `operator_service_account_id`.